Orphaned `claude` processes that outlived the program that started them were the problem behind one addition in version 0.1.74 of the Claude Agent SDK for Python. The SDK runs the CLI as a subprocess, and that release made sure live subprocesses were terminated once the parent process exited. The mechanism was an atexit handler registered by the SDK.